**Q: I keep seeing AUTONOMAD come up when people talk about planning trips with Claude. What is it?**

AUTONOMAD is a travel plugin listed in the Claude marketplace. Its listing sums it up as "Flights, hotels and tours booked in one payment, and changed when plans change, all from Claude." That covers two jobs: putting a trip together and paying for it once, then handling changes to it afterward, with Claude as the place where the conversation happens. The listing adds one condition on the second job, which is that asking Claude to rebook or cancel depends on adding AUTONOMAD's Trip Concierge.